# Checking and Restarting PulseAudio for the Zoom Video SDK for Linux

Raw audio in the Zoom Video SDK for Linux depends on PulseAudio. The setup guide in the Zoom plugin's video-sdk skill, found under `partner-built/zoom-plugin` in the anthropics/knowledge-work-plugins GitHub repository, states that PulseAudio is required for raw audio functions and that, without it, audio raw data callbacks will not work. The guide's status command, `pulseaudio --check`, appears in three places.

During configuration, the check guards the start command. PulseAudio is started only if it is not already running:

```bash
pulseaudio --check || pulseaudio --start
```

In verification, the same check is paired with `echo` so that it prints either "Running" or "Not running". Verification continues with two `pactl` commands that list the audio devices, sinks in one and sources in the other, and it ends by displaying the Zoom configuration file, `~/.config/zoomus.conf`:

```bash
pulseaudio --check && echo "Running" || echo "Not running"
pactl list sinks short
pactl list sources short
cat ~/.config/zoomus.conf
```

The third appearance is in troubleshooting, as the last step of the fix for PulseAudio not starting. That fix first kills the existing instance with `--kill`, then starts fresh with `--start`, and finally checks the status:

```bash
pulseaudio --kill
pulseaudio --start
pulseaudio --check
```

The conditional start and the restart treat an existing instance in opposite ways. The conditional start leaves a running instance alone, while the restart sequence removes the existing instance before launching a new one.